**Workspace-scoped API key as the fallback**

An API key scoped to one workspace is the second-choice way for an application built on Claude Managed Agents (beta) to authenticate to the Claude API. It is meant for cases where the preferred method is out of reach. That preferred method is a Workload Identity Federation rule, which should likewise be enabled in just one workspace.